Two entries in a `headers` list whose names differ only in capitalization are a repeat, and a repeat isn't allowed, because the Claude Tag API ignores case in header names. Some headers can't be set at all: anything beginning with `Proxy-`, along with `Host`, `Connection`, `Keep-Alive`, `Upgrade`, `TE`, `Trailer`, `Transfer-Encoding` and `Content-Length`. These limits apply to the `bearer` type of Bundle credential, which adds HTTP headers to Claude's request. The API is a beta for Claude Enterprise organizations only.